# On-call runbook: 5xx responses from the Compliance API

Use this card when an integration with the Claude Platform Compliance API starts logging server errors. Record the status, the `x-should-retry` header, `error.details.error_code` (if present), the endpoint and the `request-id` header before acting.

**Step 1: a 500 with `x-should-retry: false`.** Stop retrying. The header marks a deterministic failure, and each attempt fails the same way. The Anthropic SDK obeys it without configuration. If the logs show repeated attempts anyway, look for a generic HTTP retry library set to retry every 5xx, and make it skip responses where the header is `false`.

**Step 2: a 500 without that header value, or a 502, 504 or 529.** Treat it as transient. Wait 1 second, then double the delay after each failure, up to 60 seconds.

**Step 3: a 503.** The same backoff applies unless the response is one of these exceptions:

- One of a small set of 503s from the local session endpoints (for sessions on users' machines) that depend on an organization's settings or encryption key, not on load.
- Error code `deletion_not_run` together with `x-should-retry: false`.
- Error code `organization_data_location_unknown`.
- A 503 from the Security posture endpoint, which can keep recurring for a single organization.

**Step 4: a 503 with no error code on a project or file delete in the new projects experience.** Do not log the delete as skipped. It might have been carried out in part or in full, so the outcome is unknown. Retry it as after a timeout.

Include the `request-id` value in any escalation to support.